How often Claude opens each bundled file of an Agent Skill helps the author decide where content should live. When one file is read over and over, moving its material into the main instruction file, `SKILL.md`, is worth considering; this pattern is called overreliance on certain sections. At the other extreme, a file may never be opened at all. Two explanations are possible: the Skill does not need it, or the main instructions do not point to it well. The name for this pattern is ignored content.